# Design note: a streaming code-audit panel on the Claude Agent SDK (TypeScript)

**Goal.** The panel shows an agent's progress live while it audits a repository, lets the user step in, and ends with a typed JSON report.

**Live output.** The query sets `includePartialMessages: true`. Messages of type `stream_event` drive the display: `text_delta` chunks are written as text, and a `content_block_start` event for a `tool_use` block shows a status such as `[Using Read...]`.

**Report data.** The report uses structured outputs. During streaming, its JSON passes through the event stream as a tool call's `input_json_delta` chunks, and those chunks are unvalidated. The panel never saves them. It waits for the final `ResultMessage` and stores the validated JSON found in that message's `structured_output` field.

**User control.** The Agent SDK supports sending messages to a running agent. The stop button relies on this to interrupt Claude's response, and the screenshot button relies on it to attach an image to a message.

An interrupt cuts the stream off mid-message. The panel still receives that message's `message_stop` before the turn ends, and it closes the in-progress reply on that event. A tool call whose block is still open at that point has incomplete input. Before Claude Code v2.1.290, a cut stream could end the turn without `message_stop`, which could leave a reply displayed as in progress. The TypeScript Agent SDK bundles Claude Code v2.1.290 or later from v0.3.290, so the project requires at least that SDK version.

**Tool access.** Which tools the agent can use is controlled through Agent SDK permissions. The status display only reports tool calls, so decisions about tool access stay out of the rendering code.